Four keys in Claude Code's `/workflows` progress view control a dynamic workflow, a script that orchestrates many subagents in the background:

* `p` pauses the run, or resumes it.
* `x` stops the selected agent. When focus is on the run, it stops the whole workflow instead.
* `r` restarts the selected agent, which must be a running one.
* `s` saves the run's script as a command.

Because `x` depends on focus, check what is selected before pressing it.